**Q: Before I hook up any tracing backend, can I just dump the spans for my Claude calls to stdout? Go, official Anthropic SDK.**

Yes. OpenTelemetry's `stdouttrace` exporter prints each span to the console. Wrap it in a tracer provider, register that provider, set a propagator, and then create the client:

```go
exporter, err := stdouttrace.New(stdouttrace.WithPrettyPrint())
if err != nil {
    panic(err)
}
provider := sdktrace.NewTracerProvider(sdktrace.WithSyncer(exporter))
defer provider.Shutdown(ctx)
otel.SetTracerProvider(provider)
otel.SetTextMapPropagator(propagation.TraceContext{})

client := anthropic.NewClient()
```

Run this before the first call that should be traced. The `SetTextMapPropagator` line matters because OpenTelemetry for Go registers no propagator by default. If you leave it out, the Anthropic Go SDK sends no `traceparent` header and Claude API spans cannot join the trace.